**The tool loop's three obligations when thinking is on**

The tool loop of any Claude API agent with thinking enabled has three obligations. It reads content blocks by their type, because a response may or may not include a thinking block. It sends each response back whole, because edited or rebuilt thinking blocks cause a 400 error. It only adds to the history, because preserved thinking ties every thinking block to what preceded it. In the Python SDK these correspond to checking `block.type`, appending `response.content` as received, and changing `messages` only through `append`.